After splitting his long agent instructions into several files, a backend developer named Okechukwu ended the main file with "see references/ for details." He then realized the line gave the agent no hint about which file to open or at what moment.

His project is an Agent Skill, with core instructions in `SKILL.md` and extra material in `references/`. A large skill should state when each reference file gets loaded, tying it to a condition the agent can observe:

```markdown
Read `references/api-errors.md` if the API returns a non-200 status code
```

That sentence is more useful than the generic pointer. It lets the agent pull in context on demand instead of up front, which is how progressive disclosure in Agent Skills is designed to work. Okechukwu writes one such trigger for every file he split out.